A platform engineer notices that her scripts ask Zoom for a fresh access token before every call, and she also wants to avoid handing out a token at the moment it runs out. The `getZoomToken()` example in the Zoom plugin for Claude, from the guide "Backend Automation with Server-to-Server OAuth", deals with both. It looks in Redis first:

```javascript
let token = await client.get('zoom_s2s_token');
```

Only if that key is missing does it request a new token from Zoom. It then stores the result with `setex`, which attaches a TTL (time to live):

```javascript
await client.setex('zoom_s2s_token', response.data.expires_in - 10, token);
```

Subtracting 10 from `expires_in` gives a 10-second buffer, so the cached copy disappears before the token actually expires and the next call fetches a new one.